During a code review at a tutoring company, Renée spots what looks like a typo. A teammate's Zoom Phone client writes "users" in its per-person paths, except in one line where the final "s" is missing. She nearly corrects it.

The teammate copied it faithfully. The Phone reference in the Zoom plugin for Claude, whose paths are generated from Zoom's official API Hub `paths` object, lists the endpoint with a singular segment:

```
GET /phone/user/{userId}/sms_campaigns/phone_numbers/opt_status
```

This operation, `getUserNumberCampaignOptStatus`, lists a user's opt statuses of phone numbers and belongs to the SMS Campaign tag. Its `/phone/user/` prefix differs from the plural `/phone/users/` of the Users-tag endpoints and of the user SMS session endpoints such as `/phone/users/{userId}/sms/sessions`. Renée leaves the line unchanged, since a shared helper that always writes `/phone/users/` would not produce the listed path.